**Logging totals for a Claude batch job**

A job log often needs five numbers about a Message Batch: requests still processing, and those that succeeded, errored, were canceled or expired. The Claude Message Batches API supplies them on the batch itself, so retrieving the batch through `messages/batches/retrieve` is enough. All five live in the `request_counts` object, shown here with the Python SDK:

```python
import anthropic

client = anthropic.Anthropic()

message_batch = client.messages.batches.retrieve("msgbatch_01HkcTjaV5uDC8jWR4ZsDV8d")
print(message_batch.request_counts)
```